Diligence is one of the 4Ds of the AI Fluency Framework, alongside Delegation, Description, and Discernment. In the Claude Academy course "AI Fluency for educators", participants practice it in AI-assisted course development through three activities: verifying accuracy, documenting the role that AI played, and maintaining academic integrity.